**If Claude builds a campaign with Adspirer Retail Ads, it goes live and starts spending right away, correct?**

No. The marketplace listing for Adspirer Retail Ads states: "New campaigns are created paused, and every spend change needs your approval." A campaign that the plugin creates therefore starts in a paused state rather than running, and a change to spend waits for you to approve it.

Within those two limits, the listing says the plugin can create and optimize Sponsored Products campaigns, keywords, bids and budgets. Adspirer Retail Ads is a Claude plugin for Amazon Ads and Walmart Connect retail media, and it does this work through Adspirer's hosted Retail Ads MCP (Model Context Protocol) server.